`allowed_callers` on Claude's web search tool controls whether search is called directly or from code execution. For `web_search_20260209` and later, its default is `["code_execution_20260120"]`. That default is how dynamic filtering works: the search runs inside code execution, where code filters the results. Whenever dynamic filtering runs, the API automatically provisions the code execution the request needs, so `tools` does not have to list the code execution tool. This Python entry is sufficient:

```python
tools=[{"type": "web_search_20260318", "name": "web_search"}]
```